**I'm new to DevExtreme and haven't even got it installed yet. Is there something in the Dx Devextreme plugin for Claude that helps me get going, or does it assume I already have a working project?**

The skill you want is devextreme-app-setup, part of the Dx Devextreme plugin made by DevExpress. It sets up DevExtreme in an Angular, React, Vue, jQuery or ASP.NET Core (Razor) app, and the app can be either new or existing. The skill handles four jobs: it scaffolds a project, installs devextreme and its UI wrapper, picks the version and loads a theme. You don't need a working project first, since scaffolding one is among those jobs.